`outreach-companion` (Outreach Companion) is a skill in the Leadfeeder plugin for Claude that helps a user personalise outreach. Given a named contact or company, it pulls visit context and recent signals and returns structured talking points for outreach. The skill is meant for use when the user wants to prepare a personalised message.